**Worked Example: Upskilling Store and Service Staff After a Pilot**

Suppose a retailer has finished a successful AI pilot and wants its frontline teams to build lasting skills. This hypothetical plan applies the recommendations in Anthropic's Enterprise AI Transformation Guide for Retail.

The retailer begins with the goal that the guide sets for frontline teams, which is to master AI as a daily tool. Store associates practice with AI-powered product information and inventory lookup. Customer service reps learn to partner with chatbots that handle routine inquiries, and content creators generate on-brand content. All three groups work on understanding when technology enhances human judgment versus when it replaces it.

Next, the retailer prepares its power users and champions. The guide recommends deep technical training for them, covering advanced features and prompt engineering techniques for retail use cases. It also expects them to act as resources for colleagues.

To keep the program from feeling like mandatory training, the retailer holds a hackathon in which teams compete to solve real business problems using AI. The guide says that hackathons inject energy and that learning happens organically in such a contest, and it advises retailers not to overlook experiential learning of this kind.

A peer mentorship program follows, with each beginner paired with an experienced AI user. According to the guide, such pairings build skills while creating support networks.

Finally, the retailer adds a certification program to validate competency and ties it to promotion decisions. That link matters in the guide's account, which says that certification signals organizational commitment when tied to promotion decisions.